**Joining a session and listening for events in a Zoom Video SDK React Native app**

The Zoom plugin, a partner-built Claude plugin in the GitHub repository anthropics/knowledge-work-plugins, helps plan, build and debug Zoom integrations. Its video-sdk skill contains a React Native troubleshooting guide for common issues. The guide has seven topics: failed session joins, inconsistent event callbacks, errors from helper methods, platform build problems, Android build failures in deep Windows paths, Metro errors in resolving the SDK package, and detection of the Android SDK. The first two topics both concern what an app has prepared by the time it joins a session.

For a join that fails, the guide names three checks. The first is the JWT (JSON Web Token): its format, its expiry and its claims should all be validated. The second is sequence, since SDK init and provider setup must have completed before the join call is made. The third is the join config, meaning the fields supplied for the join. Their names deserve a careful reading, because one field is spelled `userName` or `username` depending on the version.

Sequence matters again for event callbacks. When callbacks appear inconsistent, the guide advises registering listeners before the join where possible. It also warns against duplicate listeners spread over multiple screens, and it says that listeners should be cleaned up or unsubscribed on unmount.

Read together, the two topics give an order of work: finish SDK init and provider setup, register listeners if that is possible at this stage, join with a valid token and correctly named fields, and unsubscribe on unmount.